Roughly eight versions is Niklas Gustavsson's own estimate of how far Spotify's tool for automating code changes had really come by the time he spoke with Boris Cherny, creator of Claude Code, on Office Hours. The number is a guess, since Spotify's team never counted the many iterations it made along the way. Officially the count is much lower: the release that Spotify shipped on the day of that conversation is called Honk V2.